One extraction per document, with no tools and no agent loop, is how the anthropics/healthcare contracts engine sweeps a corpus. To verify that step, the contracts `verify` skill calls for a run with `--limit 2` on a scratch `CLAUDE_HEALTHCARE_DATA` database, plus a run that supplies `--groups` with a single family JSON covering two documents, after which `shard_coverage` should list `family:<label>` workers. The script that takes these flags and does the sweep is `sweep.mjs`.